Three administrative goals in Claude Code each map to one key in `managed-settings.json`. Keeping outdated installs from starting, say anything before 2.1.285, is the job of `requiredMinimumVersion`. Clearing session transcripts and some other local data once 7 days pass is done with `cleanupPeriodDays`. Greeting all users with a startup message takes a list of strings under `companyAnnouncements`. The values here are examples for an organization to replace:

```json
{
  "requiredMinimumVersion": "2.1.285",
  "cleanupPeriodDays": 7,
  "companyAnnouncements": [
    "Welcome to Acme Corp! Review our code guidelines at docs.example.com"
  ]
}
```